**Finding a cloud home for a Fable prototype**

On the Claude API, a wine importer's engineer built a prototype in which Claude Fable 5.1 logs in to vineyard trade portals and notes new allocations. Management now asks which cloud platform could host it, naming Amazon Bedrock (bedrock-runtime), Claude Platform on AWS, and Microsoft Foundry (hosted on Azure).

The prototype depends on the browser use tool, which gives Claude member tools such as `navigate` and `left_click` that the importer's own browser automation executes. Amazon Bedrock (bedrock-runtime) and Claude Platform on AWS both list Claude Fable 5.2, Claude Fable 5.1, and Claude Fable 5 for the tool through the Messages API. Microsoft Foundry (hosted on Azure) lists no Fable model for it, so changing the Fable version does not help there. The engineer reports that either AWS platform keeps the model, while Azure-hosted Foundry requires a listed Opus, Sonnet, or Haiku model.